**`injection_location` on an `environment_variable` vault credential**

`injection_location` controls where in an agent's outbound request the secret of an `environment_variable` credential may be substituted. It is an optional object within `auth` in the Claude API's beta endpoint `POST /v1/vaults/{vault_id}/credentials` and has two optional booleans. `body` substitutes the secret when its placeholder appears in the request body. `header` substitutes it when the placeholder appears in a request header value.

```json
{
  "auth": {
    "type": "environment_variable",
    "secret_name": "EXAMPLE_API_KEY",
    "secret_value": "YOUR_SECRET",
    "networking": { "type": "unrestricted" },
    "injection_location": { "header": true, "body": false }
  }
}
```